A paint advisor for a hardware store started getting validation errors the day its developer added a friendly note, "Two primers matched", ahead of the product sheets that the catalog tool returns.

In the Claude Messages API, those sheets are `search_result` blocks, which Claude can cite by source and title. A custom tool's findings go back in a message with `"role": "user"`, inside the `content` array of a `tool_result` block whose `tool_use_id` equals the `id` of the assistant's `tool_use` block. Once that array contains one `search_result`, every block in it must be a `search_result`. The note can move into a result's own `content` array, where it also becomes citable:

```json
{
  "role": "user",
  "content": [{
    "type": "tool_result",
    "tool_use_id": "toolu_01A09q90qw90lq917835lq9",
    "content": [{
      "type": "search_result",
      "source": "https://store.example.com/primers",
      "title": "Primers",
      "content": [
        { "type": "text", "text": "Two primers matched." },
        { "type": "text", "text": "Bonding primer suits glossy tile." }
      ],
      "citations": { "enabled": true }
    }]
  }]
}
```